# Mailbox search in Claude for Outlook

Mailbox search in Claude for Outlook finds a past conversation by topic. It is a keyword search, using words Claude picks from the request, and it covers only the user's own mailbox. Results return as citations that open the source message in Outlook, so each answer can be verified against the original email. Search may not work with Chrome or Microsoft Edge (Outlook on the web) or the WebView2 Runtime (Outlook on Windows) at version 137 or earlier. The add-in is on Pro, Max, Team, and Enterprise plans and third-party platforms, not Free.